**Half our company uses claude.ai Enterprise seats, and a few people have personal Pro plans. Will Access Transparency log Anthropic's views of those chats?**

It won't. Access Transparency records human views by Anthropic personnel of prompts and responses sent through the Claude Messages API or Claude Code sessions, and both groups you describe are excluded.

Claude for Enterprise and Claude Apps are outside its coverage. That category includes claude.ai Enterprise seats, Claude for Work, Cowork and Claude in Chrome. The Claude consumer products are also outside it: the Free, Pro, Max and Ultra plans. Don't expect `anthropic_access` activities in your Compliance API Activity Feed for content in any of those products.